Enabling a federation rule in a second workspace, or in all of them, breaks Workload Identity Federation exchanges on Claude Platform that never specified a workspace. They receive `401 authentication_error`, and the authentication history gives `workspace_id_required` as the reason. Supply the `wrkspc_...` ID of the workspace you want. `ant` CLI users add `workspace_id` to a federation profile and select it by name through `ANTHROPIC_PROFILE`. A raw `POST /v1/oauth/token` call carries it in the `workspace_id` body field, and the environment variable for it is `ANTHROPIC_WORKSPACE_ID`.